**Nothing opened or sent when forking a Claude Code cloud session**

An attempt to fork a Claude Code cloud session from the command line ends with no session opened and nothing delivered. Claude Code explains the outcome with `--fork-session can't fork a cloud session, so nothing was opened or sent`, one of the errors that can occur when sending to a cloud session. The limit lies in the flag named in the message: `--fork-session` is unable to fork a session that is a cloud session.